# Replay Theater: tested behavior, untested paths and status

Replay Theater is an example mod for Claude Code, meaning a plugin whose hooks module can draw its own interface. It records file edits during a turn and presents them in a pane afterwards. Its authors built and tested it on Claude Code 2.1.280, and they separate what they exercised from what they only wrote.

In testing, a rename across three files produced 5 edits, and the pane stepped through all of them. A Write of a new file showed as a single step.

Two paths are marked untested. The first is MultiEdit. Claude Code 2.1.280 doesn't have a MultiEdit tool, but the mod includes handling for builds that have it, turning each edit into its own step. The second is the fallback for a terminal that can't place a pane, in which case the replay is drawn in the band, the strip above the prompt. The authors tried widths of 80 and 120 columns, and both placed the pane, so the fallback was never tested.

Subagents get a specific treatment. The mod groups work by turn with `turn.start` and `turn.complete` and skips subagent turns, but the edits that subagents make are still included in the replay of the main turn.

The mod's status matches its role as an example. It depends on no other packages and carries no third-party notices. Distributed as-is within claude-code-playground, it is not an official Anthropic product, and its publication implies neither support nor maintenance.